The Quality dashboard of the Claude for Manufacturing plugin (in Anthropic's claude-plugins-official repository) is a live page in the Claude artifact store with the fixed title `<Site>: Quality Register`. Two skills publish it, `ncr-writeup` and `root-cause-capa`, and `inspection-to-capa` publishes it as well because it runs those two. The dashboard holds `ncrs` records as defined in `contracts/quality-register-record.md`.